**One million tokens as a prompt ceiling**

A prompt of 1,800,065 tokens was refused by the Claude Messages API because it passed a limit of 1,000,000 tokens, which the error reported as `prompt is too long: 1800065 tokens > 1000000 maximum`. That request, from a Claude Cookbook example on extended thinking, set `max_tokens=20000` and used adaptive thinking through `thinking={"type": "adaptive"}`, the mode in which the model chooses how much to reason. The one-million-token maximum belongs to the model it called, Claude Sonnet 5.5.